**I assumed that hitting the Claude API's server-side time limit always surfaces as an error. A colleague says it doesn't have to. Who's right?**

Your colleague. Resumable Messages, a feature that is in beta and that you have to enable, changes the outcome. With it enabled, a request that reaches the server's time limit ends in an HTTP 200 response carrying `stop_reason: "server_timeout"` instead of a `timeout_error`. Code that treats every 200 as a finished answer therefore needs to check `stop_reason` once the feature is on. The behavior has exceptions, so keep your `timeout_error` handling. Consider enabling Resumable Messages when a request can reach that time limit.